A classroom aide will be passing out leveled math sheets to three tables and wants to know what order things appear on the page, so she can point every child to the same spot.

Worksheets made with the `k12-lesson-differentiation` skill from Anthropic follow one outline in its math reference. It opens with a title naming Group A, B or C and the lesson, followed by name and date lines:

```markdown
# [Group A / Group B / Group C] — [Lesson Title]

**Name:** _________________ **Date:** _________
```

Next comes a Vocabulary section that also carries the sentence supports. The problems follow. After them come any add-ons that belong to one tier only, each under its own heading. The sheet closes with an "If you finish early" section and then a "Reflect" section. The same outline defines all three worksheet documents, so the order holds at every table.